Identity & Access set to "Can manage" is a powerful admin permission in a Claude Enterprise custom role. It lets members create and edit groups and roles, and that includes the definition of the very role they hold. It also lets them turn on Owner access (beta), the permission that gives a custom role all of an Owner's admin permissions. Members with it can therefore expand their own access, so it should go only to trusted security and IT administrators.